**Q: What control does my client have over the threads a workflow run spins up? Can I watch them, message them, kill them?**

**A:** You can watch them, but not steer them directly. In Claude Managed Agents (beta), the server creates threads for a dynamic workflow run as the workflow needs them. A thread is a context-isolated event stream within the session, and a run's threads have the ordinary type `session_thread`.

Your client can list, read and stream each one as it would any child thread. It can't send input to a run's thread or interrupt it by its ID. To halt a run's threads, ask the agent to stop the run; a run stopped by the agent ends with `result.type` set to `stopped`.